# Decision guide: wait for a slow web-search batch, or cancel it?

You submitted a very large batch through the Message Batches API, Claude Platform's asynchronous way to process many Messages requests. The requests use web search, and the batch's `processing_status` is still `in_progress`.

**Is the tool unsupported?** It is supported. Web search works in batch requests, along with the other server tools: web fetch, code execution, MCP connectors, advisor, and tool search. Batches use the same server-side agentic loop as synchronous Messages API calls.

**Can the delay be expected behavior?** It can. To stop concurrent batch work from exhausting an organization's web-search rate limit, the batch worker throttles `web_search` for each organization. Very large web-search batches might therefore need more time.

**Wait when** you still want the answers. The batch retries throttled requests on its own, and your code has nothing to handle.

**Cancel when** the work is no longer wanted, for example because the prompts contain a mistake. The cancel endpoint accepts a batch that is still processing. In the Python SDK, `cancel` takes the batch ID and returns the batch object:

```python
import time
import anthropic

client = anthropic.Anthropic()
batch_id = "msgbatch_01HkcTjaV5uDC8jWR4ZsDV8d"

client.messages.batches.cancel(batch_id)

while client.messages.batches.retrieve(batch_id).processing_status != "ended":
    time.sleep(60)
```

Either choice can use the same `retrieve` loop. After a cancel call the status first reads `canceling`, and it becomes `ended` once the cancellation is finalized. A batch left to run also finishes at `ended`, so one polling routine that tests for that value covers both paths.